The pitch-deck skill in Anthropic's financial-services repository sets out typical rounding conventions for market sizes shown on investment banking slides. Large markets of $10bn or more round to the nearest $1bn, so 18.5 becomes $19bn. Markets under $10bn round to the nearest $0.5bn or $0.1bn, with 2.3 shown as $2.5bn. Size ranges match the precision of their sources, as when 14.9-22.1 becomes $15-22bn. The skill says to adjust these conventions to the magnitude of the values and the template's style.